**Q: We set up the employment-legal plugin a while back and I just need to change one setting. Do I have to sit through the whole setup interview again?**

No. The Employment Counsel plugin (`employment-legal`) in Anthropic's GitHub repository anthropics/claude-for-legal includes a `customize` skill for this purpose. It changes one thing in your employment practice profile without repeating the cold-start interview, which is the first-run setup, and without hand-editing YAML. Run it with:

```
/employment-legal:customize
```

An optional argument can follow the command: either the name of a profile section or a description of what you want changed. The skill's description also lists phrases meant to trigger it, namely "change my [thing]", "add a jurisdiction", "update my profile", "edit my config" and "customize".